Priya, a second-year law student in a housing clinic, spoke with the same tenant three ways in one week: a phone call, a text message, and a conversation in the clinic hallway. She wants one place where all of it lives.

In the Claude for Law School Clinics plugin (legal-clinic, in Anthropic's anthropics/claude-for-legal GitHub repository), that place is the `client-comms/` folder. It holds communication logs organized by case. Every case gets its own folder, and inside is a running file called `log.md`. That file tracks each client contact in both directions, incoming and outgoing, whether it happened by phone, email, text, letter or in-person meeting. Priya's call, text and hallway conversation all go into her tenant's single `log.md`, so the history of contact sits together regardless of channel.